**Q: I want to run several Claude Code sessions at the same time on one feature. How do I decide which pieces can go in parallel and which can't?**

Divide the work by the files it touches. Anthropic's AI-native SDLC playbook, written by Louis Claxton and dated August 21, 2026, advises the engineer to split the job into tasks that touch different files. The plan produced in plan mode, one of the plays in the playbook's Build stage, is the tool for seeing where the work is independent. A parallel session is another full Claude Code instance working on a separate task, and it knows nothing about the other sessions. Tasks that share files should therefore not be spread across sessions. The playbook says to run those in a single session, one after another.